Budget spreadsheets at a landscaping supplier are next in line for automation. The developer who set up the company's Claude API integration is asked to list, for each Claude tool in use, whether the no-storage arrangement they hold with Anthropic applies. A colleague suggests ticking the box for Claude for Excel too.

The box stays empty. Claude for Excel is not currently eligible for zero data retention (ZDR), the arrangement that prevents prompts and responses from being stored at rest after a response is returned, except where needed to comply with law or combat misuse.

If the team wants the spreadsheet work done within its arrangement, one route is to send the content from the company's own code through the Messages API (`/v1/messages`), which is ZDR eligible. Not every API feature qualifies: the code execution tool, for instance, is not ZDR eligible.